**So a malformed date blew up my scheduling tool and took the whole script down with it, oops. Is there some special way to report failures to Claude, or do I just restart?**

Catch the exception and report it as a tool result. In Claude API tool use, a failure goes back in an ordinary `tool_result` block holding the error text plus `is_error: true`, and that flag is the only difference from a successful result. In Python, where `block` is the `tool_use` request that failed and `exc` is the caught exception:

```python
tool_results.append(
    {
        "type": "tool_result",
        "tool_use_id": block.id,
        "content": str(exc),
        "is_error": True,
    }
)
```

The model, `claude-opus-5-6` for example, receives the flag with the message and can retry with corrected input, ask the user for clarification, or explain the limitation.